**Q: Tab signatures for TRES Realized Gains & Losses, Asset Balances V2, Archives, Asset Roll Forward and ERP Pre-Sync?**

The tres-report-analyzer skill in the TRES Finance plugin for Claude Code identifies these XLSX exports as follows:

- Realized Gains & Losses: `Summary Per Asset`, `Summary Per Year`, `Summary per Tx Activity` and `raw_data` with a Realized Gain column.
- Asset Balances V2: `Asset Balances - PT`, `Cost Basis` and `raw_data`.
- Asset Balances - Archives: `Fiat Value Summary`, `Amount Summary By Application`, `Amount Summary` and `raw_data`.
- Asset Roll Forward: `Overview` and `raw_data` with a Safety Check column.
- ERP Pre-Sync: `Chart of Accounts Summary` and `raw_data` with Configuration Status.